Lucía coordinates translations of museum labels. She has one quality checklist for every batch, and she doubts that an agent marking its own work would be strict.

In Claude Managed Agents, a graded task is called an outcome, and its checklist is the rubric: markdown with explicit per-criterion checks. It can be supplied inline:

```json
{"type":"text","content":"…"}
```

It can also be supplied as a file:

```json
{"type":"file","file_id":"…"}
```

The file form fits Lucía's recurring batches, because the rubric is uploaded once through the Files API and reused across sessions.

Her doubt is addressed by the grader. It is provisioned automatically and works in a separate context window, isolated from the agent's choices. It returns a pass/fail explanation, which is fed back to the agent for the next iteration.